**I like to think out loud with long pauses, and Claude Code's tap-mode voice dictation used to cut me off after 15 seconds. Has that changed, and do I lose my words when it stops?**

It changed in Claude Code 2.1.332. Tap-mode voice dictation now keeps the microphone on until 60 seconds pass without new words or until 10 minutes elapse. The earlier limits were 15 seconds and 2 minutes. You don't lose what you said when a limit is reached: the text is kept unsent, and your next tap adds to it, so you can continue the same prompt across several taps.